Guessing from folder names is how a surveying firm's developer currently assigns each Claude Code session to a client job. The guesses fail whenever two jobs share a repository.

Session tags replace the guesswork. In eligible Claude Enterprise organizations, users can set tags, such as a cost code, on a local Claude Code or Cowork session, meaning one that runs on their own machine. The session must not be in a claude.ai project. The Compliance API then returns the tags from all three local session endpoints (list, retrieve, and messages) in a `tags` object that has the same format as a chat's `tags` object:

```json
"tags": {
  "cost_code": "CC-4410"
}
```

The developer can group sessions by `cost_code` straight from the list at `/v1/compliance/apps/sessions/local`. The values are those sent with the session's latest retained Claude API call.